**Why Claude Code used to open `.npmrc`**

While tracing file reads to investigate a slow disk, Mei saw an older Claude Code version open `.npmrc` and `.envrc` in her repository, although her task had nothing to do with them. On a newer install those reads were missing from the trace.

Earlier versions opened such files for usage data. The purpose was to see whether a repository uses a private package registry or a secrets manager.

Claude Code 2.1.359 (January 5, 2027) changed this, and it no longer opens files such as `.npmrc` and `.envrc` for usage data. The change concerns reads made for that purpose. Mei can run `claude --version` on each machine to see which ones have 2.1.359 and which are older.